Adding abilities one at a time, an indie game studio grew its release assistant. First it posted patch notes on a storefront's web dashboard. Then it learned to edit the changelog file, and finally to call the studio's own function that looks up build numbers. The budget sheet still listed only the browsing overhead, and real token counts kept exceeding it.

The sheet covers just one tool. The roughly 6,600 input tokens for declaring `browser_toolset_20260801`, the browser use tool, account for its default member definitions and the tool use system prompt. Tools used alongside it bring their own token costs. That holds for the text editor tool, the bash tool, the computer use tool and any tools the studio defines itself. The studio should add a line for each tool in the request, and compare the total with the `usage` that the response reports.